A developer named Kofi wants two things from his Claude Code extension. It should let him jump back to an earlier point in the conversation from his own panel, and it should block an accidental wipe while a release checklist is still open.

Claude Code 2.1.333 (November 30, 2026) supplied both for mods, the plugin code that hooks events and makes `$` calls. It added `$.session.load`, which a mod uses to resume, clear, branch or rewind the conversation between turns. It also added a `session.load` event for `/resume`, `/clear`, `/branch` and `/rewind`, and a mod can veto that event. Kofi's hook vetoes it while the checklist is open.

One side effect matters for older code: hooks on `*` or `session.*` began hearing `session.load` in that release, so Kofi should check how his wildcard hooks handle it.